**Q: I assumed JetBrains added Claude purely on the strength of benchmarks and that its users never asked for it. True?**

That assumption is mistaken, because customer demand also validated the decision. Vladislav Tankov, AI Director at JetBrains, said in Anthropic's customer case study: "Our customers actively requested Claude integration in our AI assistant—some contacted our technical leads directly through LinkedIn." Testing did matter too: JetBrains evaluated multiple AI models before selecting Claude in Amazon Bedrock, the fully managed service from AWS, for its performance in code-related tasks and for the benefits of Bedrock. Requests from customers supported that choice.